**Decision guide: computer use in the Desktop app or the Claude Code CLI?**

Computer use lets Claude open apps and control the screen. Both the Desktop app and the Claude Code CLI offer it, and a few questions settle which to use.

**Which operating system are you on?** Windows users need the Desktop app, which supports macOS and Windows. The CLI is macOS only, from macOS 14, and needs an interactive session. Pro, Max and Ultra plans have computer use; on Team and Enterprise it is in public beta, with Claude Code v2.1.336 or later and an Owner's activation required.

**How will you turn it on?** Desktop has a toggle in Settings. In the CLI, run `/mcp` and enable `computer-use`.

**Do you want a choice about hidden apps returning?** While Claude has full control of the screen in the CLI, other visible apps are hidden so that it deals only with approved ones, and the terminal stays in view for you to watch. Auto-unhide is always on in the CLI, so the hidden apps are restored when the turn ends. Desktop makes auto-unhide an optional toggle.

**Are there apps you want denied?** Add them under **Denied apps** in the Desktop app's Settings. The CLI uses the Desktop list, provided you run Claude Code v2.1.339 or later.

**Are you testing an iOS flow?** Consider this prompt:

```text
Open the iOS Simulator, launch the app, tap through the onboarding
screens, and tell me if any screen takes more than a second to load.
```

In the CLI, computer use drives the iOS Simulator with no XCTest code to write. Sent in the Desktop app, the prompt makes Claude open the iOS Simulator pane.